**After a token refresh I'm holding a new access token, a new refresh token and a new expiry. Which goes where when I write them back to a Claude Managed Agents vault in Ruby?**

Send all three through the beta call `client.beta.vaults.credentials.update`, which rotates the stored credential. The access token and the expiry sit directly in `auth`, and the refresh token goes one level down in `refresh`.

```ruby
client.beta.vaults.credentials.update(
  credential.id,
  vault_id: vault.id,
  auth: {
    type: "mcp_oauth",
    access_token: "xoxp-new-...",
    expires_at: "2026-05-15T00:00:00Z",
    refresh: {refresh_token: "xoxe-1-new-..."}
  }
)
```

The hash also carries `type: "mcp_oauth"`. The `expires_at` value is a timestamp string, here later than the `"2026-04-15T00:00:00Z"` that the credential was created with. You need two IDs on hand: the credential's, passed first, and the vault's, passed as `vault_id:`.